**Boolean setting entries in `claude_user_settings_updated` (Compliance API)**

`multimodal_pdfs_enabled`, `gdrive_enabled`, `google_drive_search_enabled`, `gmail_integration_enabled`, `google_calendar_integration_enabled`, `research_mode_enabled` and `computer_use_enabled` are entry types that can appear in the `updates` array of a `claude_user_settings_updated` activity. That activity, returned by the Claude Compliance API at `GET /v1/compliance/activities`, means a user updated their personal settings. All seven entry types have an optional `current_value` and an optional `previous_value`, each a boolean or null. Among them, only `google_calendar_integration_enabled` is on the list of settings whose changes are recorded; older events may also list other settings.

```json
{
  "type": "google_calendar_integration_enabled",
  "previous_value": false,
  "current_value": true
}
```